**Letting someone look at settings without touching them**

Each quarter, Marguerite takes screenshots of billing pages for her hotel group's finance auditor, because she worries that real access could lead to an accidental change. The group uses a Claude Enterprise plan.

A custom role with the "Can view" admin permission level replaces the screenshots. In Organization settings > Roles, Marguerite, an Owner, creates a role, sets Billing to "Can view" on the Permissions tab, assigns the auditor's group, and saves. The auditor's role must be set to "Custom."

The auditor then sees the same pages and settings as someone who can manage Billing, with every control disabled or shown as read-only. This level suits finance auditors, compliance reviewers, security teams, and anyone else who must see configuration without changing it. Analytics behaves differently: its "Can view" level isn't read-only.